**Q: I'm a brand designer and I never touch code. I've got Figma files, a few decks, our logos, and our fonts. Can Claude turn that pile into something it reuses, or do I need a developer?**

You can do it from a regular chat. Ask Claude to build a design system, which is the set of colors, typography, components, and layout patterns it applies to new designs and decks. In a chat, Claude can work from your connected apps, uploaded files, Figma files, decks, logos, and fonts. This route works best for brand design systems with fonts, colors, and guidelines. Design systems are in beta on Pro, Max, Team, and Enterprise plans; Enterprise needs an owner to turn them on first.